For search result citations in the Claude Messages API, `cited_text` equals the text of `content[start_block_index:end_block_index]` joined together, where `content` is the text-block array of the cited `search_result`. The start index is 0-based and included, while the end index is excluded. A result with just one text block can therefore be cited in only one way, with `start_block_index: 0` and `end_block_index: 1`, and the whole block is returned. This text does not count toward output tokens.